An operations manager's staff live in Slack all day, and she wants them to ask for research briefs there instead of in a browser tab. `vercel-labs/cma-chat-sdk` is the research analyst from the Chat SDK × Claude Managed Agents quickstart ported to Slack, as a template deployable with Vercel.

The deploy flow helps her create a Slack app and a Redis store. It then asks for `ANTHROPIC_API_KEY`, `CLAUDE_AGENT_ID` (the analyst agent) and `CLAUDE_ENVIRONMENT_ID` (its sandbox environment). She gets them from the Claude Console, or runs the template's setup script for the last two. To customize it, she clones the repository created from the template and asks Claude for help:

```bash
git clone https://github.com/<your-account>/claude-research-analyst
cd claude-research-analyst
claude "retune the analyst's model and system prompt, then publish the new version"
```